# Organization data exports in the Compliance API activity feed

Anthropic's Compliance API lists a tenant's activities at GET `/v1/compliance/activities`. An organization data export shows up in this feed under three activity types, each marking a different moment in the life of the export.

| Activity type | What it records |
|---|---|
| `org_data_export_started` | The export was started. |
| `org_data_export_completed` | The export was completed. |
| `org_data_export_accessed` | The export file was accessed or downloaded via a signed URL. |

Completion and retrieval are separate events. A completed record says that the export finished, while the accessed record is the one that marks someone reaching the file through its signed URL.

Two optional fields describe the export itself. The first, `export_type`, appears on all three activity types and can be `"conversations"`, `"workbench"`, `"unspecified"` or null. On a completed record it names the data set that was exported, and on an accessed record it names the data set that was downloaded. Completed and accessed records written before the field was introduced do not have it.

The second field, `scope`, gives the breadth of the export on started and accessed records. It is `member_own_data` when the export holds nothing but the requesting member's own data. Every other export leaves the field out, and so do records written before `scope` was introduced. A missing `scope` therefore has two possible explanations: the export was not limited to the requesting member's data, or the record is older than the field.